While filling the model dropdown of an open-source terminal chat client, a maintainer copies in every name from Anthropic's price list. A contributor asks whether users can really call the three Mythos entries.

A listed price does not mean open access. Claude Mythos 5.2, Claude Mythos 5.1 and Claude Mythos 5 are all marked limited availability. Limited access means that a model is available only to organizations verified through Anthropic's verification programs, and the Cyber Verification Program is one such program. An organization requests access by applying to the program that covers its use case.

The maintainer can label those three options as requiring verification. Claude Fable 5.2, Claude Fable 5.1 and Claude Fable 5 carry no limited-availability mark, and each is priced the same as the Claude Mythos model with the matching version number.